An engineer at a trade association is building a page for the annual members' meeting. Nothing else needs to be on screen, so she wants the familiar Zoom call to fill the page.

Client View of the Zoom Meeting SDK opens a full-page meeting with the traditional Zoom UI. The Zoom plugin's Embed Meetings guide, in Anthropic's knowledge-work-plugins repository, imports `{ ZoomMtg }` from `@zoom/meetingsdk`, loads dependencies with `ZoomMtg.preLoadWasm()` and `ZoomMtg.prepareWebSDK()`, and then initializes:

```javascript
import { ZoomMtg } from '@zoom/meetingsdk';

ZoomMtg.preLoadWasm();
ZoomMtg.prepareWebSDK();

ZoomMtg.init({
  leaveUrl: 'https://your-app.com/meeting-ended',
  success: () => {
    ZoomMtg.join({
      sdkKey: SDK_KEY,
      signature: signature,
      meetingNumber: '123456789',
      passWord: 'password',
      userName: 'John Doe',
      userEmail: 'john@example.com',
      success: (res) => { console.log('Joined meeting', res); },
      error: (err) => { console.error('Join error', err); }
    });
  }
});
```

`ZoomMtg.join()` is called inside the `success` callback of `ZoomMtg.init()`. The `leaveUrl` is the address to which members are redirected when they leave.